An administrator facing a Code session that won't start in Claude Desktop on 3P can ask two quick questions: is the named program actually there, and can it be executed? A "no" to either one explains the failure, since Claude Desktop can't use a missing or non-executable file to start Claude Code. The file in question is the corporate launcher, the organization's program for starting Claude Code, which `processWrapper` or `CLAUDE_CODE_PROCESS_WRAPPER` names in Claude Code's managed settings. Launchers apply on macOS and Linux devices and SSH hosts.